A developer of a podcast-transcript indexer wants the lead agent to clone itself for long episodes. The prompt draft says "spawn self for each episode", and a teammate suggests creating a helper literally called "self" so the wording matches.

Skip that helper. In Claude Managed Agents (beta), the roster entry `{"type": "self"}` lets a coordinator delegate to copies of itself, and the coordinator sees that entry listed under its own name. No agent on the roster should be named `self`. The prompt should use the coordinator's name, as in this Python SDK call:

```python
lead = client.beta.agents.create(
    name="Index lead",
    description="Indexes transcripts. A copy can own one episode.",
    model="claude-opus-5-6",
    system="Spawn an Index lead per long episode. For hundreds of episodes, start a workflow run.",
    multiagent={"type": "multiagent_20261001",
                "subagents": {"type": "enabled", "predefined_agents": [{"type": "self"}]},
                "workflows": {"type": "enabled"}},
)
```

Since the coordinator picks agents by name and description, its own `description` matters here too.